Anyone following the work on Model Context Protocol (MCP) Server Cards has two places to look. Proposal review and technical discussion happen in a 60-minute Working Session held weekly, and the Discord channel for the group is #server-card-wg. Both are listed under operations in the charter of the MCP Server Card Working Group.